`aws-external-anthropic:AssumeConsole` is the IAM permission that gives access to the Claude Console for Claude Platform on AWS, where Console access is federated through AWS IAM. Assume an IAM role that has it. Then, on the Claude Platform on AWS service page in the AWS Console, select **Admin** or **Developer** and click **Sign in**. The AWS Console issues a JWT and redirects you to `platform.claude.com`. On your first sign-in, the platform provisions your Claude Console user just-in-time.